To get higher effort in Claude Code on Amazon Bedrock, Anthropic advises setting the effort level directly. The reason is that Bedrock is an example of a provider where the per-turn keyword has no power to raise effort, and the same advice holds for any other such provider. That keyword, which lifts one terminal turn to xhigh effort on supported models through the Claude API, is `ultrathink`.